A two-hour JWT is too long-lived to authenticate an app in the Claude Platform OAuth beta if the issuer still has the default limit of 1 hour. The limit is counted from the time the identity provider issued the JWT, which is the `iat` claim. The expiry in the `exp` claim has to fall within that window. The setting that defines the window for a client assertion is the issuer's maximum lifetime.